**Turning metrics into stories that match a team's look**

Metrics can become a drafted data story or a narrated video, prepared together with Claude and left for the user to review before it is shared. Matching a team's own look and feel is handled through support for design systems. Anthropic listed both capabilities among the ways teams can use Claude Data, which became generally available on November 10, 2026.